Pattern 18, "Tautological reduction", is one of the verifier patterns in Anthropic's math-olympiad plugin. It applies when a reduction chain ends at "estimate X would finish it". The verifier takes each identity the chain has already proved and substitutes it into X. If the result is the starting conjecture, or something at least as strong, the chain went in a circle. In the file's example, "Suffices to show ∫|P|² ≤ C·H" is not a reduction, because the chain itself proved ∫|P|² = H + 2Re(OD') exactly.